"The call succeeded, so where is my playlist?" A volunteer at a community radio station fetched the weekly schedule that a Claude agent produced and expected bytes, but the value that came back is a response object.

In the Anthropic Go SDK, `client.Files.Download` returns a response whose `Body` holds the file's content. Getting it onto disk takes four steps: read the body with `io.ReadAll`, close it, check the read error, then write. Below, `f` is a file listed from a Claude Managed Agents session and `outDir` is an existing directory. `f.Downloadable` must be true, because the download fails with a 400 otherwise.

```go
resp, err := client.Files.Download(ctx, f.ID, anthropic.FileDownloadParams{})
if err != nil {
    panic(err)
}
data, err := io.ReadAll(resp.Body)
resp.Body.Close()
if err != nil {
    panic(err)
}
if err := os.WriteFile(filepath.Join(outDir, f.ID), data, 0o644); err != nil {
    panic(err)
}
```